**Our event log is immutable and keeps full Claude Haiku 5.5 responses, thinking included. Each request is derived from it. Does that clash with stripping thinking after compaction?**

It works if you record a marker. When client-side compaction keeps recent turns verbatim on a model with preserved thinking (the Claude API's check of replayed `thinking` against its original history), assistant turns older than the compaction boundary must go out without `thinking` and `redacted_thinking` blocks, identically each time.

Your log still holds those blocks, so a rebuild has no way to know which ones to omit unless something says so. Store a marker for the compaction and have the rebuild read it on every request. The same thinking is then stripped each time, including after a restart, and removed blocks never reappear.